"Setup and Train sysVI", Step 3 of the sysVI workflow in the bio-research plugin's scvi-tools skill, uses the standard SCVI class despite its name. Sample serves as the within-system batch, and system enters as a categorical covariate. A commented-out line shows the call for true sysVI, if the installed version has it. Because sysVI may be accessed differently depending on version, the step says to check the scvi-tools documentation for the current API.

```python
scvi.model.SCVI.setup_anndata(
    adata,
    layer="counts",
    batch_key="sample",
    categorical_covariate_keys=["system"]
)

# For true sysVI (if available in your version)
# scvi.model.SysVI.setup_anndata(...)
```